# How to work through Claude Code's lists and menus

These steps use interface improvements from Claude Code 2.1.281, dated September 23, 2026.

## Move through `/workflows` or `/mcp`

That release brought both lists in line with Claude Code's other lists.

1. Open `/workflows` for workflow runs or `/mcp` for MCP servers.
2. Page with PgUp and PgDn, or use Home and End.
3. Step through rows with j and k, the arrow keys, or the mouse.
4. If `select:previous` or `select:next` has been rebound, expect the lists to follow it, since the release made their arrows respect those rebinds.

## Stop one workflow run

Put the pointer on the run in `/workflows` and press `x`. In 2.1.281 the key was made to stop the run that the pointer is on, so check the row first.

## Find a skill synced from claude.ai

1. Open the `/` menu, `/skills`, `/context`, or the Installed list in `/plugin`.
2. Look for the skill's short name, which the release began showing in place of `anthropic-skills:<name>` in those four places.
3. If the short name isn't there, look for the prefixed form. The short name appears only when no other command uses it.

## Learn where to edit a hook

1. Open `/hooks`.
2. Go to the hook's detail screen.
3. Read the kind of hook and the place to change it. Version 2.1.281 added both, replacing a pointer that always led to settings.json.